**Q: Can I cap how long-lived the JWTs from our identity provider may be when they're exchanged with the Claude API? And what's the ceiling?**

Yes. Set `max_jwt_lifetime_seconds` on the federation issuer, the record for your external OIDC provider. It is the maximum allowed spread between an assertion's `iat` (issued-at) and `exp` (expiry) claims, and it ranges from 1 to 176400 seconds, which is 49 hours. To allow at most one hour, send this body to `POST /v1/organizations/federation_issuers/{federation_issuer_id}`:

```json
{"max_jwt_lifetime_seconds": 3600}
```

Assertions from the issuer must carry both `iat` and `exp`. An assertion with a missing `iat` is rejected, so check that your provider includes it.